An ambiguity in brand materials that cannot be resolved should leave the team with a "confirm or override" choice rather than a dead end. For that reason an agent recommendation is mandatory on each open question, which has three fields:

```markdown
1. **[Question Title]**
   - What was found: [conflicting or incomplete info]
   - Agent recommendation: [suggested resolution with reasoning]
   - Need from you: [specific decision or confirmation needed]
```

Questions blocking guideline completion are grouped as High Priority. Claude receives these instructions from guideline-generation, a skill in the Brand Voice plugin that Tribe AI built for Claude Cowork.